`resume_session_id` is the argument of the `run_review` helper that links two reviews in the Claude Cookbook recipe "Build a scheduled repository reviewer" (Claude Agent SDK for Python, published August 26, 2026). The follow-up review hands it the first run's `session_id` and supplies the follow-up output schema in the same call, so the agent continues the earlier conversation. In the recipe's recorded run, both reviews reported the same session id.

```python
second = await run_review(
    repo=REPO_DIR,
    label="run-2",
    prompt=FOLLOW_UP_PROMPT,
    schema=FOLLOW_UP_REVIEW_SCHEMA,
    max_turns=FOLLOW_UP_MAX_TURNS,
    resume_session_id=first.session_id,
)
```

Here `first` is the outcome that `run_review` returned for the initial review.